A data analyst named Tomás builds a spreadsheet of the traffic rules his organization has set up, with one column for the HTTP verbs each rule covers. Several rows come out blank, and he has labelled them "matches nothing".

That label is backwards. His rows come from the Claude Compliance API (`GET /v1/compliance/activities`), specifically the `ccr_agent_proxy_rule_created` and `ccr_agent_proxy_rule_updated` activities. An agent proxy rule decides what happens to a session's matching outbound requests, and the `methods` array lists the HTTP methods it matches, such as `GET`. An empty list means the rule matches every method.

```json
{ "type": "ccr_agent_proxy_rule_updated", "methods": [] }
```

Tomás should render an entry like this one as "all methods". On the created activity, `methods` describes the new rule; on the updated activity, it describes the rule after the update.